**How to show a Claude agent the elapsed time**

An agent on the Claude API can be nudged to finish sooner with two prompt changes that Anthropic measured on Claude Opus 5.5: one sentence saying that time matters, and a running clock.

**Step 1: add the sentence.** Append it to the end of the task in the agent's first `user` message, separated from the task by a blank line. If a lead agent delegates to helper agents, end each helper's brief with the same words.

```text
<your task text>

Time matters here: do not spend time that can be avoided, and the earlier a correct result is obtained, the better.
```

**Step 2: add the clock.** Before every request, the first one included, compute the elapsed time in whole seconds and put it at the end of the newest `user` message in this format:

```text
[elapsed 252s]
```

**Step 3: place the clock correctly.** There are two cases. On the first request, the clock is a text block of its own that follows the task. When the newest `user` message carries tool results, the clock goes inside the last tool result, at the end of its text, after a blank line:

```text
<text of the last tool result>

[elapsed 252s]
```

**Step 4: leave the history alone.** Don't delete or update earlier clocks, and don't edit the system prompt. Because the older parts of the conversation stay unchanged, the prefix stored by prompt caching still matches on the next request. In a team, all agents read one shared clock.